Noor has written a job for the claude-code-action repository that can't meet one of the required safeguards, and the automated check keeps rejecting it. A colleague suggests switching the check off for now.

The repository's CLAUDE.md rules that out: "Do not skip or weaken the check." It provides exemptions instead. A job that cannot use the egress-firewall runner (`ubuntu-24.04-firewall`, which filters outbound traffic) or auto permission mode (`--permission-mode auto`) is added, with the reason, to the matching exemption table in `.github/scripts/check_workflow_hardening.py`. One condition applies: a job listed in `EXEMPT_FROM_AUTO_MODE` must set no permission mode at all. If Noor's job goes in that table, she removes any permission mode from it.

Two further rules cover her workflow regardless of exemptions. Its `permissions:` block stays minimal, and it never prints tokens or environment variables in workflow logs.